**Q: One of my build commands always pokes at a few paths it doesn't really need, and Claude Code's sandbox reports a violation every time. It's expected, so can I quiet those reports?**

That is the job of `sandbox.ignoreViolations`. It silences the sandbox's violation reports for paths that a command is expected to probe. The keys that control which paths sandboxed commands can read and write are separate and live under `sandbox.filesystem`.

You can place `sandbox.ignoreViolations` in any Claude Code settings file: the user file `~/.claude/settings.json`, the project file `.claude/settings.json`, the local file `.claude/settings.local.json`, or managed settings from your organization.